Midway through creating a workspace for a service that classifies warehouse sensor logs, an operations developer hits a question about the product's end users. She wants to know what her reply sets in motion and where to find the identifier her code needs.

She is in the Claude Console on Claude Platform, setting up Enterprise Frontier Safeguards (EFS). Her company holds the key and bucket, and the application has no approved user profile yet. Choosing **No** while EFS is selected creates or selects the user profile that covers the whole application, and that profile is marked as non-promptable. Two things follow. She opens the Console's **User profiles** page and copies the profile's ID, then waits for Anthropic's approval. Her Anthropic account team is the contact for following up on it.